**If you want this restriction, use this setting**

Operators of a self-hosted Claude Managed Agents server often begin with a restriction in mind. Each case below names the setting that serves it and what the setting leaves open.

**"Agents should have no web tools."** `web_tools.enabled` controls `web_search` and `web_fetch`, and it defaults to `false`. The default flips to `true` once any other `web_tools` setting is present. If you keep a domain list in the file for later, write `enabled: false` beside it.

**"Agents should read only a few sites."** Use `web_tools.allowed_domains` (`CMA_WEB_TOOLS__ALLOWED_DOMAINS`). Those domains become the only ones readable through the web tools, and each entry includes its subdomains.

**"Agents should read everything except a few sites."** Use `web_tools.blocked_domains` (`CMA_WEB_TOOLS__BLOCKED_DOMAINS`). Choose this list or the allowed list, because you don't set both.

**"Repository contributors shouldn't steer agents."** An agent can follow skills found in `.claude/skills` in its session's repositories, so whoever can commit there can instruct it. `git.repository_skills: false` stops the server from telling the agent to look in that directory. It doesn't hide the files: an agent that lists them can still find a skill and follow it.

**"Tokens shouldn't gain scope without a person."** With workload authorization grants, the server gets an agent's access token from an OAuth authorization server listed in `agent_identity.wag.authorization_servers`. Leave `allowed_step_up_scopes` unset on the entry, as it is by default. The field names values beyond the credential's scope that an MCP server can request through an `insufficient_scope` error. When the authorization server permits it, any MCP server under that entry can add them to any agent's token without anyone's approval.

```yaml
web_tools:
  allowed_domains:
    - example.org
git:
  repository_skills: false
```

Here the web tools are on, since `allowed_domains` is set.